Path B is the route in the rfq-to-quote design step (Claude for Manufacturing plugin) that adapts a prior part's model to a new drawing. The adapted model is always a new document, so the skill tells Claude to decline, in one line, any request to update the prior model in place. When the prior part model is unavailable, the line falls back to path C2, where the model is built from the drawing in a new document, and the skill states the fallback and the reason for it.